**The Three Services in the MCP Tunnel Compose File**

A Docker Compose deployment of MCP tunnels for Claude Platform (research preview) can use programmatic access, meaning the host authenticates through Workload Identity Federation. In that arrangement the compose file defines three services: `setup`, `cloudflared` and `mcp-proxy`.

The `setup` service provisions credentials. It is built on the very image the proxy uses, `us-docker.pkg.dev/anthropic-public-registry/images/mcp-proxy`, but starts at a different entrypoint:

```yaml
entrypoint: ["/setup"]
command:
  - init
  - --api-url=https://api.anthropic.com
  - --output=dir:/data
  - --token-version=1
volumes:
  - ./data:/data
profiles: ["setup"]
```

You invoke it with `docker compose run --rm setup`. Its output goes to `/data`, and that mount is writable.

The `mcp-proxy` service sees the same host directory, but only for reading. It mounts `./data` at `/data` with `:ro`, and it mounts its configuration file, `./config/mcp-proxy.yaml`, at `/etc/mcp-gateway/config.yaml`, also with `:ro`.

The `cloudflared` service takes the `TUNNEL_TOKEN` environment variable and runs `tunnel --no-autoupdate run --url http://localhost:8080`. That `localhost` address reaches the proxy because `network_mode: "service:mcp-proxy"` places cloudflared inside the proxy's network namespace.

All three share one set of hardening choices. Images are pinned by SHA-256 digest, each container runs as `user: "65532:65532"`, `read_only: true` locks the filesystem, `cap_drop` removes `ALL` Linux capabilities, and `security_opt` carries `no-new-privileges:true` to disable privilege escalation.